**Type of `Params` on a batch request, Go SDK for Claude? Tried `MessageNewParams`, no luck.**

It's `anthropic.MessageBatchNewParamsRequestParams`. The Message Batches API types in the Go SDK are separate from `anthropic.MessageNewParams`, the struct for ordinary Messages API calls. Most of the fields are the same, so the change is largely a matter of swapping the type name:

```go
req := anthropic.MessageBatchNewParamsRequest{
    CustomID: "ticket-42",
    Params: anthropic.MessageBatchNewParamsRequestParams{
        Model:     "claude-opus-5-6",
        MaxTokens: 16000,
        Messages: []anthropic.MessageParam{
            anthropic.NewUserMessage(anthropic.NewTextBlock("Classify this support ticket")),
        },
    },
}
```

`Model`, `MaxTokens` and `Messages` appear as shown, and the messages are still `anthropic.MessageParam` values. "Most" is not "all", so check each field that you move across.